**How the Zoom plugin maps the macOS Meeting SDK**

The Zoom plugin for Claude is a partner-built plugin in the anthropics/knowledge-work-plugins repository on GitHub, meant for planning, building and debugging Zoom integrations. Its Meeting SDK macOS skill carries a reference file called the macOS Reference Map, kept at `partner-built/zoom-plugin/skills/meeting-sdk/macos/references/macos-reference-map.md`. The file acts as an index to Zoom's own material on the Meeting SDK for macOS.

Two Zoom sites stand behind the map. The first is the documentation at https://developers.zoom.us/docs/meeting-sdk/macos/. The second is the API reference, listed by its address https://marketplacefront.zoom.us/sdk/meeting/macos/annotated.html.

A crawl coverage snapshot in the map records how many pages were captured from each site: `45` docs pages and `528` API reference pages. Most of the captured material is therefore API reference.

For a body of that size, the map singles out key entry pages into the API reference. Five are individual files: `annotated.md`, `classes.md`, `files.md`, `hierarchy.md` and `pages.md`. Two more entries, `functions*` and `globals*`, are written with an asterisk and stand for groups of pages.

The map also summarizes where the API's notable surface areas lie. It lists the ZoomSDK service/controller interfaces; the modules for meeting, audio, video, share, webinar and breakout; the interfaces related to AI companion, smart summary and avatar; and the raw data helper/delegate interfaces.